Input validation on a form that creates Claude Tag Bundle credentials needs both a character count and a byte count for names. Count characters for the credential's label, `display_name`, and stop at 255. Count bytes for each header's `name`, with a maximum of 128, and for `username`, which needs at least 1 and at most 512. Values that slip past these checks draw a `400` with no error code from the Claude Tag API, a beta open only to Claude Enterprise organizations.